`RUN-NOTES.md` sits at the root of Anthropic's GitHub repository anthropics/code-migration-kit-with-claude-code. It keeps the receipts behind the run1-toml artifacts, which were preserved from the Claude Code Migration Kit's first dogfood run, a migration of the PyPI package toml 0.10.2. The README in `examples/run1-toml` refers to the file by the relative path `../../RUN-NOTES.md`, two directories up from that folder.